**`recruiting-pipeline` and `interview-prep`**

`recruiting-pipeline` and `interview-prep` are two skills in Anthropic's HR Plugin, meaning domain knowledge that Claude uses automatically when relevant. `recruiting-pipeline` tracks and manages the recruiting pipeline through its source, screen, interview and offer stages. `interview-prep` creates structured interview plans, which include competency-based questions, scorecards and debrief templates. The plugin is built primarily for Cowork and also runs in Claude Code.